SEC Rule 204-2, the books and records rule, is summarized in the July 2026 compliance checklist of Anthropic's Claude for Financial Advisors plugin. According to that summary, an adviser retains a copy of every advertisement and of communications relating to advice given or to the receipt or disbursement of funds or securities. The adviser also keeps substantiation backup for material claims of fact, the questionnaires or surveys behind ratings, and written agreements with promoters.